**Q: We've sent Palmate a few change requests through the Claude plugin. I assume there's no way to see where they stand without leaving Claude?**

There is a way. The Palmate plugin for Claude provides a `/request-status` command that checks the status of your Palmate change requests:

```
/request-status
```

A change request is a request that Palmate change your bot or project. The plugin's other command, `/change-request`, is the one that asks Palmate for such a change, and `/request-status` is the one you run to see how those requests stand.